Spotify's background coding agent, built on the Claude Agent SDK, takes a natural language prompt and works on its own until a pull request is merged. Anthropic's customer case study on Spotify reported two results for it. The agent saved engineers up to 90% of the time they would have spent writing complex code migrations manually, and it generated more than 650 pull requests per month that were merged into production. The 90% figure is an upper bound, stated as "up to," and applies to complex migrations.